**Q: Our backend is Go and PHP. Is Claude's refusal fallback middleware Python-only?**

No, both of your languages have it. Client-side fallback ships in seven Claude SDKs: Python, TypeScript, C#, Go, Java, PHP, and Ruby. It's beta middleware, code that runs around each request, and it retries a refused Messages API request on the next model in a list you supply. The usage pattern is to add the middleware to the client along with your fallback models and then call the beta Messages method. Names and options vary by SDK, so the Python class name `BetaRefusalFallbackMiddleware` shouldn't be assumed to carry over unchanged to Go or PHP.